**Replaying a `thinking` block to a different Claude model**

A `thinking` block on the Claude API has a `signature` recording the model that produced it and the conversation before it. When the block is replayed to a different model, passing the model check (can this model read the producer's blocks?) is only the first step. The reading model goes on to run the prefix check, which asks whether the earlier conversation is unchanged. A history edit made before the switch therefore still counts against the block. Claude Opus 5.5 reading a Claude Sonnet 5.5 block is one such case.